A person may gain a classic Claude project without anyone inviting them individually, or lose it on leaving a group when they have no other route to it. Both happen because the project was shared with a group, an Enterprise plan feature in beta where access tracks membership. The access also ends if the group itself is deleted. Allow up to five minutes for an access change to take effect, and expect a few minutes before a group that was just made visible shows up in the sharing picker.